A freelance developer has set up a Visual Studio project for a desktop app that joins Zoom calls, and she now needs classes that react when sign-in finishes, when the call changes state, and when recording starts or stops. She would rather not write them from a blank file.

The partner-built Zoom plugin in Anthropic's knowledge-work-plugins GitHub repository has a Windows reference for the Zoom Meeting SDK, and it supplies three C++ event listener templates. An event listener here is a class whose methods receive notifications from the SDK. The three files split the work by topic:

- `AuthServiceEventListener.cpp` covers authentication, login, logout and identity expiry.
- `MeetingServiceEventListener.cpp` covers meeting status changes and other meeting notices.
- `MeetingRecordingCtrlEventListener.cpp` covers recording status and recording privileges.

Each template includes its own header and `<iostream>`, and most methods print a console message that she can replace with her app's logic.